**Teaching Claude how to call HubSpot's API**

A private app token lets Claude Tag reach HubSpot, but Claude also needs to know how HubSpot's API is called. That knowledge comes from a second piece added alongside the HubSpot connector: the HubSpot plugin in Anthropic's plugin marketplace. Admins can include it through the connect form when the form offers it, or add it on the Skills and plugins tab.